**Q: What do I actually get out of the On-Call Kit after it has read through a team's incident history?**

That step is Phase 1, called Mine. In the fictional web-shop example in Anthropic's oncall-kit repository it produced three kinds of output. First came three drafted reference files for the failure classes. Second was a `lessons.md` seeded with 33 entries, from the 33 incidents mined. Third was a routing tree with two flagged conflicts. The example illustrates a conflict this way: CODEOWNERS named `@payments-core`, while the threads showed `@risk-eng` actually responding to decline spikes. The conflicts were flagged in this phase and resolved later, during the Phase 2 interview.